A survey-analysis product adds a "Disconnect Claude" button. The first version just deletes tokens from the database, which tells Anthropic's side nothing.

Claude Platform OAuth (beta) has a revocation endpoint for this, `https://auth.claude.com/v1/oauth/revoke`. A `POST` carries the client authentication parameters plus exactly one target:

- `connection_id`, an `ocon_` ID, ends one of the app's connections.
- `user_profile_id`, a `uprof_` ID for the record representing a customer, ends all of the app's connections on that profile.
- `token`, an access or refresh token, ends its connection and all of that connection's tokens. An access token from the deprecated `org:billing_attribution` scope is an exception and ends only itself.

```json
{
  "connection_id": "ocon_01HV9Z",
  "client_id": "YOUR_CLIENT_ID",
  "client_assertion_type": "urn:ietf:params:oauth:client-assertion-type:jwt-bearer",
  "client_assertion": "JWT_FROM_IDENTITY_PROVIDER"
}
```

The capitalized values are placeholders. If an OAuth library adds `token_type_hint`, `auth.claude.com` accepts it and ignores it.